**One wrong model, two possible error texts**

Point an effort-changing `system` message at Claude Fable 5, or any model without per-message effort (beta), and the request fails with a 400. The wording depends on the platform. Amazon Bedrock responds with `Extra inputs are not permitted`, both for those models and for Claude Opus 5. Outside Bedrock, the unsupported models produce `output_config.effort requires a model that supports per-turn effort; this model does not`.